Anyone writing their own false positive filtering criteria for the Claude Code Security Reviewer GitHub Action can look at a full worked sample before starting. The documentation points to a complete example written for a modern cloud-native application. That sample sits in the `examples` directory of the anthropics/claude-code-security-review repository, at the path `examples/custom-false-positive-filtering.txt`.